Priya leads four backend engineers who all use Claude Code. She spent weeks tuning her `.claude` directory, and now her teammates ask her to send the folder over chat whenever she changes something. Two of them are already running older copies, and nobody can tell which version is current.

A Claude Code plugin solves this. A plugin is how Claude Code packages a setup and moves it from one person to the next. It is a single installable unit with one version, and it bundles what Priya has been sharing by hand: skills, subagents, hooks and MCP server configs. It can also carry language server protocol servers, background monitors and themes. Once Priya packages her directory as a plugin, each teammate does one install of one version, and nobody has to copy files between machines and hope that they stay in sync.